# Design note: authenticating an Activity Feed reader on three platforms

**Goal.** One internal tool reads the Compliance API Activity Feed for three organizations: a standalone Claude Console organization on the Claude API, one on Claude Platform on AWS, and one on Claude Models on Google Cloud (Anthropic managed). The three do not share a credential model, so the tool gets one adapter for each.

**Claude API adapter.** It authenticates with a Console Admin API key (`sk-ant-admin01-...`), issued on the Claude Console's Admin keys page. That key type also works with the Admin API and with Safety Cases. Safety Cases access requires a key created while the Safety Cases API is available.

**AWS adapter.** It uses AWS credentials, and the calling principal needs the `ListComplianceActivities` IAM action. Enablement comes first: someone with the Admin role turns on the **Compliance API** toggle on the Console's Compliance page, or Update Compliance Settings is called with AWS credentials. Both methods require `UpdateComplianceSettings` on `Resource: "*"` for the IAM principal.

**Google Cloud adapter.** It uses Google Cloud credentials and builds its URL from the base URL without the workspace, followed by this path:

```
/v1/compliance/activities
```

Enablement here is done by a holder of the `roles/claude.admin` IAM role, who opens the Claude Console from the Google Cloud console and switches on **Compliance API** on the Compliance page.

**Keys not provisioned.** The AWS and Google Cloud organizations create neither a Compliance Access Key nor an Admin API key, so their adapters have no key setting.

**Out of scope.** The tool does not read flagged messages. That operation takes an access token in place of a key and would need its own authentication path.